A weather-data company is moving its forecasting assistant from the Claude API to Google Cloud. Regional model runs take minutes, and the assistant fields questions during them. The lead developer worries that the move will shrink his model choices.

The assistant relies on async tools on the Messages API: the wait tool is declared in `tools`, and slow calls first get a `tool_result` block with `status: "running"`. Claude Models on Google Cloud (Anthropic managed) and Claude Models on Google Cloud (Google managed) both support the feature on the same 14 models as the Claude API and Microsoft Foundry (hosted on Anthropic):

- Claude Opus 4.8, 5, 5.5 and 5.6
- Claude Sonnet 5, 5.5 and 5.6
- Claude Haiku 5.5
- Claude Fable 5, 5.1 and 5.2
- Claude Mythos 5, 5.1 and 5.2

Either Google Cloud offering keeps his choices for this feature intact.